A developer building a data-cleaning assistant sees friendly replies in chat, but as soon as the agent tries to run a shell command, everything goes quiet. No error appears anywhere.

In self-hosted Claude Managed Agents, tools such as `bash` are run by a worker, a process that polls the session's environment. A session with no worker still gets replies from Claude. It then waits silently at the first call that needs a worker.

The developer should check that a worker is polling the environment that this session uses. The waiting session continues as soon as a worker runs the call. If a worker is present, there is a second cause to look at: a session also stalls when its memory stores fail to mount.